**Q: Does the Anthropic TypeScript SDK's webhooks resource have the usual create, list and delete methods? Which endpoint do they hit?**

It has none of those. The Webhooks resource is in the beta namespace at `client.beta.webhooks`, and it has exactly two methods: `parseUnverified` and `unwrap`.

Their shape differs from most of the SDK's resource methods. Each takes a single `body` argument rather than an ID or a `{ ...params }` object. Both are listed with the return type `void`, and neither is listed with an HTTP verb or path, unlike a method such as `client.beta.files.list`, which maps to GET /v1/files.

```ts
client.beta.webhooks.parseUnverified(body);
client.beta.webhooks.unwrap(body);
```